**Adding reminders or new instructions without breaking thinking blocks**

Agents often need to remind Claude Fable 5.1 of something each turn, or to alter its instructions or tools mid-session. Inserting and deleting reminder text, or rewriting `system` or `tools`, changes content ahead of existing thinking blocks, which fails the Claude API's prefix check. Appending avoids this. For new instructions or tools, send a mid-conversation system message. For a one-turn reminder, append an entry like this one:

```json
{"role": "system", "content": "Please remove all mannered prose.", "clear_at": "next_user_message"}
```

That entry is a turn-scoped system message, a beta feature enabled by the `mid-conversation-system-clear-at-2026-08-21` header.